An agent created in Claude Managed Agents (beta) can end up able to delegate and to start workflow runs even though its configuration mentions neither. This happens on the `multiagent_20261001` type, where an omitted member takes its default at creation. Both `subagents` (delegation) and `workflows` (phased multi-agent runs) come on, while `advisor` stays off until it is enabled with a model. Keeping workflows off therefore takes an explicit `workflows: {"type": "disabled"}`.